**Odd one: in Claude Desktop on 3P my marketplace `credentialHelper` gets through our proxy, but my `inferenceCredentialHelper` doesn't. Don't all helper scripts get the same environment?**

They don't. A plugin marketplace's `credentialHelper` receives the app proxy (`egressProxyUrl` or `egressProxyPacUrl` if set, otherwise the OS settings), resolved for the marketplace's host and passed as `HTTPS_PROXY` and `HTTP_PROXY`. That injection is skipped if the environment that starts Claude Desktop already sets proxy variables, if the host's proxies are all SOCKS, or if no proxy can be resolved. `inferenceCredentialHelper`, `bootstrapHeadersHelper`, and helper scripts in `managedMcpServers` entries get nothing injected and run with the app's environment. Set the proxy inside those scripts, for example in a shell script:

```sh
export HTTPS_PROXY=http://proxy.example.com:8080
```